A caterer tells Claude to execute his holiday campaign, but he has neither pasted a plan nor pointed to one. The canva-creator skill in Anthropic's small-business plugin catches this in its pre-flight check, which runs before Stage 1, the posting calendar. The check covers five items: the brief, the Canva tier, the HubSpot tier, brand assets and a generation budget.

The brief comes first, since the skill takes an approved content brief as its input. If none has been referenced or pasted, the skill has Claude say: "I'll need the content brief before I can build the campaign. Do you have one from the content-strategy skill, or would you like to write one now?" The caterer can then supply a brief from content-strategy or write one on the spot.